**Q: Some developers keep switching off auto-update for our internal marketplace in `/plugin`. Can I decide that for everyone?**

Yes. Set `autoUpdate` on the marketplace's `extraKnownMarketplaces` entry in Claude Code managed settings. Use `true` to keep plugin auto-update on across the fleet, or `false` to keep it off:

```json
{
  "extraKnownMarketplaces": {
    "your-marketplace": {
      "source": { "source": "github", "repo": "your-org/your-marketplace" },
      "autoUpdate": true
    }
  }
}
```

Once the managed entry sets the field, Claude Code refuses the user's `/plugin` toggle with an error that starts `Auto-update for '<name>' is set by`. If the managed entry leaves `autoUpdate` unset, the user's toggle persists.